**I set `desktopHome` in our third-party Claude Desktop configuration, and now `coworkTabEnabled` does nothing and Allow Cowork is gone from Setup. Did I break something?**

Nothing is broken. `desktopHome`, added in v2.31226.0 (2026-10-08), controls Unified Claude (beta), which combines Chat and Cowork. In that release, `chatTabEnabled`, `chatAdvancedFileAnalysisEnabled` and `coworkTabEnabled` had no effect while the key was set.

The Setup window changed to match. Its Allowed surfaces section gained two switches for the key: "Opt into the new Chat and Cowork unified view" and "Chat and Cowork unified view". With the key set, Allow Chat, Allow Cowork and Advanced file analysis were hidden, but their values were kept. A single "Chat and Cowork unified retention period" set both retention periods.